The `xlsx` skill in Anthropic's claude-agent-sdk-demos Excel demo sets how zeros, percentages and multiples look in a financial model. All zeros, percentages included, are displayed as "-" by means of number formatting, with `$#,##0;($#,##0);-` given as an example. Percentages default to the 0.0% format, which has one decimal. Valuation multiples such as EV/EBITDA and P/E are formatted as 0.0x.